"It took fewer seconds" is all that a furniture retailer's developer wrote beside one change to the assembly-help chatbot, which uses the Claude API. A reviewer asks: fewer than what, how certain, and did the answers get worse or pricier?

The options table of a measured latency search answers all of that in its Result column. A pass runs several configurations (mixes of model, effort and thinking) over the same eval tasks, interleaved, and the baseline, meaning the current setup, is always among them. For each lever, Result gives the ratio to the baseline of that same pass, not to a baseline from some other pass. The ratio comes with its interval. Quality follows, and then cost per task. The developer rewrites the cell in that order: ratio with interval, quality, cost per task.